Amara, a technical writer, tidied the engineering team's review guidelines and pasted in a few references. The file has only a dozen links and none point at code being changed, yet the next automated review skipped it.

Code Review, Claude Code's reviewer for GitHub pull requests, reads these instructions from `REVIEW.md`. Its **Claude Code Review** check run reported "they link to a file this pull request modifies, or carry more links than the review checks". That wording doesn't mention broken syntax, but a link the review can't parse is one of the causes behind it: a `REVIEW.md` with a malformed Markdown link gets skipped.

The remedy is to fix the link or remove it. Amara rereads each link she pasted, and because this is the root `REVIEW.md`, she also inspects the files that it includes.